`"tool_call"` and `"tool_result"` are the two `Turn` roles reserved for tool activity in the hillclimb state schema (v2), used by the Claude API skill's eval report. A `Turn` is one transcript entry, and its other roles are `"system"`, `"user"` and `"assistant"`. In a tool turn, the `content` string holds the pretty-printed arguments or result, and the optional `name` field identifies the tool.

```json
{ "role": "tool_call", "name": "lookup_order", "content": "{\n  \"order\": 4521\n}" }
```